An engineer at Anthropic has been invited to join the board of a nonprofit. She needs to learn whether the role clashes with her job, and she hopes the answer arrives before the board's next meeting.

Her request goes through the Outside Business Activity Request Form, one of the Claude-powered workflows built by Anthropic's legal team. The form expedites conflict-of-interest (COI) review for Anthropic employees who want to consult or join a nonprofit board.

Anthropic explains the reason for it in terms of lawyer time. Its employment lawyers were previously spending significant time on routine COI form reviews, and the workflow takes the routine cases off their plate. Lawyers keep the decision, since Claude's recommendation on each submission is sent to them for approval.